A developer building on the Claude Managed Agents beta might expect every related API to want an `anthropic-beta` value. Two of them do not, because they have left beta: ordinary requests for files and for skills go out with no beta header. These are the Files API and the Skills API. Only a file listing filtered to a session with `scope_id` still calls for one, `managed-agents-2026-04-01`.